`rejected` in `programs.efs.status` calls for three actions when the end customer gets zero data retention (ZDR) from a platform: stop ZDR, remove the customer's eligibility mark, and treat them as a customer without Enterprise Frontier Safeguards (EFS). A value of `pending` calls for action when it follows an earlier `active` value, and in that case the platform stops ZDR.